The outage has been mitigated, and the engineer who led the response owes a write-up to colleagues who were asleep and have never touched the service. The `incident-postmortem` skill of the claude-tag-oncall plugin runs in the Slack incident channel after mitigation. Claude gathers the channel, the alert thread and the live data, then writes a one-screen zero-context postmortem, meaning one written for a reader who has never seen the service or the incident. It covers what happened, impact with numbers, detection, a timeline with durations, why, the fix, and follow-ups with owners, along with one before/during/after chart. The result is for a person to edit and publish. If the oncall memory, the workspace's shared oncall notes, holds a template for his team, the postmortem follows it.